**Are prompts stored when requesting schema-conforming JSON?**

No. Sending Claude a prompt together with a JSON schema leaves neither the prompt nor the generated output in storage. The schema is treated differently: it is cached, for a period of up to 24 hours counted from the last time it was used. These are the terms under which structured outputs has qualified eligibility for zero data retention (ZDR), and they come with restrictions that apply to Covered Models.